Some suppliers give a validity period instead of an expiry date. The claude-for-manufacturing plugin converts such a period to a date in code, counting from the bid's `received_at` timestamp, and displays both the period and the date. A directly stated date is recorded as is. The supplier-bid contract keeps the result in `validity_until`, next to two other commercial terms taken as the supplier gave them: `freight_basis` for the Incoterm or freight term, and `moq` with `moq_uom` for the minimum order quantity.